# Questions from new users of the Claude Desktop Code tab

The **Code** tab is Claude Code inside the Claude Desktop app. These answers cover its workspace.

**My folder has no instructions for Claude. Can I get a starting point?**
In a local session, look at the **Environment** card in the session details panel, the cards beside the chat. If it shows **Instructions** and that entry is empty, **Draft for me** has Claude suggest instructions from the folder's files. You need a Pro, Max, Ultra, Team, or Enterprise plan and Claude Desktop v18.19841.0 or later.

**Where is the Save button in the file pane?**
There is none by default, as edits save automatically. Uncheck **Auto save** in the pane's **⋯** menu to save manually, then use **Save** to write a change or **Cancel** to revert it. When a warning says the file changed on disk, pick whether to overwrite that version with your edits or discard them.

**Why won't my minimized pane move?**
It is probably docked beneath the session details panel's cards, where it can be neither moved nor resized. Hide the panel to make it float in a corner of the chat. Hovering then shows its header, which you drag to another corner. The resize point is the pane's corner nearest the chat's center.

**Should I pick Thinking or Verbose?**
These are view modes for the chat transcript. Choose Thinking to follow Claude's reasoning while tool calls stay collapsed. Choose Verbose when you are debugging why Claude took a particular action.

**A colleague mentioned a Summary mode. Where is it?**
It is listed in Claude Desktop versions before 1.46388.1. Sessions still set to Summary open in Normal once the app is updated.